A developer extending Voxel51's open-source FiftyOne platform may need to scaffold a custom plugin with operators and panels, build a UI with the VOODO design system, generate a Jupyter notebook, or keep code within FiftyOne's style conventions. The same developer may run into common problems with persistence, connections or performance. Help with all of these comes from the development skills of the FiftyOne plugin for Claude.